# How to Fetch One Session Thread from the Claude API with curl

Get Session Thread is a beta Claude API endpoint for Managed Agents. It returns a single thread, meaning one execution thread inside a session. These steps call it directly at `api.anthropic.com`.

**1. Collect both identifiers.** The route is `GET /v1/sessions/{session_id}/threads/{thread_id}`, so it needs two path parameters, `session_id` and `thread_id`. Both are strings. Put them in the shell variables `SESSION_ID` and `THREAD_ID`.

**2. Make the API key available.** The request below reads it from `ANTHROPIC_API_KEY` and sends it as a bearer token in the `Authorization` header.

**3. Choose the headers.** The endpoint lists three headers, each marked optional: `anthropic-version`, a string; `anthropic-beta`, an array of `AnthropicBeta` values; and `anthropic-workspace-id`, a string. The Claude API example sends the first two and omits the workspace header.

**4. Send the request.**

```bash
curl https://api.anthropic.com/v1/sessions/$SESSION_ID/threads/$THREAD_ID \
    -H 'anthropic-version: 2026-10-21' \
    -H 'anthropic-beta: managed-agents-2026-04-01' \
    -H "Authorization: Bearer $ANTHROPIC_API_KEY"
```

The two Anthropic headers are in single quotes because they hold fixed text, and the `Authorization` header is in double quotes so that the shell expands the key.

**5. Keep the version and beta pair when changing platforms.** The examples for Claude Platform on AWS and for Google Cloud (Anthropic managed) send the same two values, `anthropic-version: 2026-10-21` and `anthropic-beta: managed-agents-2026-04-01`, even though their URLs and credentials differ from the ones shown here.